Working out how to get from one place to another, anywhere in the world, is the stated purpose of a travel plugin in the Claude marketplace on claude.com. The plugin is Rome2Rio. Users who find it there will see the short tagline "Discover how to get anywhere" beneath its name, along with an "Add to Claude" button for adding it.